**The project is on screen, yet the request says it is missing**

An architecture studio's developer builds an internal directory of the Claude projects that its design teams use. For one project the lookup fails, although a colleague has it open at that moment. The developer's script has already marked it as removed.

The script calls the Compliance API and gets a 404 with type `not_found_error`. In the usual case, that status means the project ID does not exist or the project has been deleted. There is an exception, though: the Compliance API doesn't return every project in the new projects experience, so a project that still exists can produce the same error.

The directory should therefore record such a project as "not returned by the API" instead of "deleted". Recent `claude_project_created` and `claude_project_deleted` activities in the Activity Feed are the place to reconcile the ID.